Switching Claude Code Review on or off for an organization leaves a record in the Claude Compliance API. That record always includes the new state as the boolean `enabled`. It may also show the environment used (`environment_id`), the configured model (`model`), spend limits (`per_review_limit_usd` and `repo_monthly_limit_usd_cents`), the review level (`review_level`), whether tip-style pull-request comments are on (`show_tips`) and whether the verification stage is on (`verification_enabled`). In results from `GET /v1/compliance/activities`, its type is `claude_code_review_config_updated`.